**Settings-file `env` entries versus shell values in Claude Code**

An entry in the `env` block of a Claude Code settings file normally beats a shell variable of the same name. Claude Code writes every `env` entry into the process environment, and that write replaces whatever value was inherited from the shell. This holds in most sessions, not all: certain sessions keep the inherited shell value, and a few variables receive special handling.